**The HTML artifact for a portfolio page**

An HTML artifact is the form in which Claude delivers a complete portfolio page. It includes the person's professional information, showcases for their projects, and design choices matched to their aesthetic preferences. The page opens in any browser, which is how the person can see how it looks. Adjusting colors, changing the project order or modifying text is done by telling Claude what should be different.